`context_management` cannot share a request with on-demand compaction (Claude API beta `compact-2026-09-04`, `"compaction": {"type": "summarize"}`). Also remove `stop_sequences`, `output_config.format` and a `tool_choice` of type `any` or `tool`; these would do nothing on a summarization call, and the API rejects them. SDK names:

- Java, PHP: `contextManagement`, `stopSequences`, `outputConfig.format`, `toolChoice`
- C#, Go: `ContextManagement`, `StopSequences`, `OutputConfig.Format`, `ToolChoice`
- Ruby: `output_config.format_` for the format field